**To be safe I listed both `claude-sonnet-4-6` and `us.anthropic.claude-sonnet-4-6` in my gateway's pricing overrides for the same upstream. Now it fails at startup. Aren't those different IDs?**

For this check they count as the same model. A Claude apps gateway fails boot when two `pricing.overrides` rows for one upstream name the same model, and that includes two spellings of one built-in model, such as the pair you wrote.

Delete one of the rows in `gateway.yaml`. The built-in ID `claude-sonnet-4-6` already covers the regional Amazon Bedrock forms that the spend meter prices as Sonnet 4.6. The restriction is per upstream, so the same model can have one row on each of several named upstreams.